Replacing the `claude_code` preset (the Claude Code CLI's system prompt) with your own `systemPrompt` string in the Claude Agent SDK does not stop most of the context that Claude Code supplies. CLAUDE.md contents, for instance, still arrive. The reason is the delivery route: this context travels in the conversation, next to the prompts sent by your code, and the system prompt is not involved. Claude Code calls these added messages system reminders.